An IT lead at a regional retailer is asked to approve the workflow add-ons that staff want for Claude, and she has been treating them as harmless text instructions. These add-ons are skills, and they can carry more than text: a skill may include third-party packages and software, or instruct Claude to install them, for use while completing a task.

Her assessment should center on the two most significant risks. The first is prompt injection, in which Claude is manipulated into executing unintended actions. The second is data exfiltration, meaning data leaking out, caused by malicious package code or by prompt-injected data leaks. Anthropic has implemented several mitigations for these risks, and the guidance remains to install skills only from trusted sources.